A quarterly portfolio review can end in a dashboard that readers interact with, and Claude can generate one from the analysis it has just performed. The user asks for it with the words "Create an interactive artifact", followed by the views to include. This step is the Create phase, the last of the three phases (Retrieve, Analyze, Create) in the portfolio performance review workflow that Claude Academy teaches for financial analysis.